# Questions About Coding Agents After an Upgrade to Claude Opus 5.6

**Why does my stream look idle while the model thinks?**
Under `display: "summarized"`, Claude Opus 5.6 holds each thinking summary until the reasoning is over, whereas Claude Opus 5.5 streams it along the way. The rest of the response still streams. The API emits an empty `thinking_delta` event roughly once a second in the meantime, so show progress and let any event reset your idle timeout.

**Why did the agent start calling tools without a plan?**
Claude Opus 5.6 might do this in agentic coding. Request progress updates in your prompt if users need the plan first. Prompts also address two other habits. It might read more than Claude Opus 5.5 with search or document tools, sometimes unnecessarily and at extra cost, so ask it to stay focused. It writes more concisely, rarely too much so for detailed work like legal review, so ask for full detail.

**Can I change the system prompt of a running conversation to add those instructions?**
Use new conversations. For each returned thinking block (the model's earlier reasoning), the API confirms that the preceding system prompt, tools and messages are the same. By default, a failing Messages API request to Claude Opus 5.6 gets a "bound to a different conversation" 400 error, even where Claude Opus 5.5 might have succeeded.

**Why did the agent lose an old tool result?**
Context editing, a beta feature, may have cleared it. Only Claude Opus 5.5 is warned beforehand. On Claude Opus 5.6, make sure that the agent saves what it needs in time.

**Does my tool loop need attention?**
It does if you offer both server and client tools. Claude Opus 5.6 combines the two in one response more frequently than Claude Opus 5.5.